Checking which GitHub repositories Claude can write to or only read under a Claude Tag Bundle means calling `GET /v1/organizations/claude_tag/bundles/{bundle_id}/repositories` in Anthropic's beta organization API. Repositories appear under the names they have at present. The response can show less than the Bundle holds, since it omits access to repositories of a personal account and any access that Claude's GitHub App is currently unable to use. The endpoint's name is Get Bundle Repositories.